A consultant preparing slides for a client's board wants to sort forecasts about AI coding tools into a few groups, so that directors can separate changes in daily engineering from changes in business results. Anthropic's 2026 Agentic Coding Trends Report offers a three-part structure. It predicts eight trends for agentic coding, the practice of having AI agents write code, and places them in three categories. Foundation trends change how development happens. Capability trends expand what agents accomplish. Impact trends affect business outcomes. The consultant can give each category a slide: one about the development process, one about the reach of the agents themselves, and one about effects on the business. All eight trends are Anthropic's predictions for 2026, announced on January 21, 2026.